**Decision record: the default model for a build-runner library**

*Context.* Our library wraps long builds as a custom tool for the Messages API, and its users deploy it on whichever cloud they already have. It relies on async tools, which keep the conversation going while a build runs. The library does two things to use the feature. It answers the build call with a `tool_result` block whose `status` is `"running"`, and it declares the wait tool in the request's `tools`. The wait tool is what Claude calls when nothing is left to do or say until a result arrives, and the application answers it.

*Option 1: Claude Opus 5.6.* It has async tools on the Claude API, on Claude Models on Google Cloud (Anthropic managed and Google managed alike), on Microsoft Foundry (hosted on Anthropic), on Claude Platform on AWS, and on Amazon Bedrock (bedrock-runtime). Two platforms don't list it: Amazon Bedrock and Microsoft Foundry (hosted on Azure). Users there would need an override.

*Option 2: a model listed everywhere.* Six models have async tools on each platform that offers the feature: Claude Opus 5.5, Claude Opus 5, Claude Opus 4.8, Claude Sonnet 5.5, Claude Sonnet 5, and Claude Haiku 5.5.

*Constraint on both options.* On Amazon Bedrock (bedrock-runtime), async tools work through InvokeModel only. Converse doesn't offer them, and they aren't available in AWS GovCloud.

*Decision.* The default is Claude Opus 5.5, from the group of six, and users may configure another model.

*Consequence.* Only select models support async tools, so a configured model needs checking. On the Claude API, the library fetches that model from the Models API and reads `capabilities.async_tools.supported` ahead of its first Messages API request.